After a week of experiments, Kwame suspects that he has removed a Python package that his spreadsheet agent demo relies on. His instinct is to install libraries one at a time from memory until things work again.

There is a shorter route for the Excel demo agent, the Claude Agent SDK demo in `excel-demo/agent` of the anthropics/claude-agent-sdk-demos repository. The agent folder contains `requirements.txt`, the file that lists its Python dependencies, so reinstalling takes two commands:

```bash
source .venv/bin/activate
pip install -r requirements.txt
```

The first line activates the demo's Python virtual environment, the isolated package set stored in `.venv`, and is run from the agent folder. The second line then installs the listed dependencies. Kwame should keep that order: activation first, installation second.